**`git commit` fails with an `index.lock` error in my Claude Code worktree. Sandbox enabled. Why?**

Check which directory you launched `claude` from. Git commands in a worktree write to the main repository's `.git` directory, which the worktree shares with the main checkout. With the Claude Code sandbox enabled, commands such as `git commit` work when the session is at the worktree's root. If you run `claude` in a subdirectory of the worktree, they fail by default with an `index.lock` error.

Start the session at the root of the worktree. The `--worktree` flag does that for you, since the root is where it starts a session:

```bash
claude --worktree feature-auth
```

For a worktree you made with `git worktree add`, change into its top-level directory before running `claude`.